**Prompts in auto mode without repeated classifier blocks**

Being asked about calls inside Claude's JavaScript doesn't always mean that the auto mode classifier kept blocking the code. In Claude Code with experimental Code Mode turned on, where Claude's code makes the tool calls, the same prompts can follow an approval that your own configuration led to. They can concern the code you approved as well as older code that is still running. The configuration to look for is an `ask` rule, or a `PreToolUse` hook (one that checks a call before it runs), on `REPL`.